**Same memory location in cloud and self-hosted sessions**

Moving a Claude Managed Agents session from a cloud environment to a self-hosted one leaves its memory paths unchanged. Both place a store named "User Preferences" at `/mnt/memory/user-preferences/`, a location that follows from the name and can't be configured. The agent learns it from the session's system prompt. In a self-hosted environment, the files arrive there through the SDK worker, `EnvironmentWorker`, which fetches them using the claimed work item's per-session `secret`. Self-hosted memory stores are not available on Claude Platform on AWS or on Claude Models on Google Cloud (Anthropic managed).